**Q: I'm new to computational work. If someone questions one of my figures half a year from now, how does Claude Science help me show where it came from?**

The feature you want is called provenance, which in Claude Science means the record of how a result was made. Artifacts that you create there, such as figures, tables and notebooks, include the exact code behind them and the environment that the code ran in. Anthropic designed this record so that anyone on your team can reproduce your results months later, and so that a figure, table or notebook can be edited or defended long after it was produced.